Google Cloud offers Claude in an Anthropic-managed form and a Google-managed form, and a developer who wants JSON described by a schema has stable support in both. The same holds for Amazon Bedrock, its bedrock-runtime, Claude Platform on AWS, Microsoft Foundry, and the Claude API itself. The model must be a supported one, and Claude 5.5 and earlier models follow some different schema rules. The feature is called structured outputs.